**Getting the whole team onto the same plugin**

Daniel, an engineering manager for a Go monorepo, keeps posting chat reminders asking people to switch on the add-on that lets Claude jump to function definitions. New hires miss the message and end up with a different setup.

Claude Code has a project setting for this, `enabledPlugins`. Adding a plugin to it turns that plugin on for everyone in the repository. It works for a code intelligence plugin, which connects Claude to a language server for definitions, references, and type errors.

The setting doesn't perform the installation. Each person still installs the plugin, either with `/plugin install` at the Claude Code prompt in a terminal, or in the VS Code extension or desktop app. Daniel's onboarding notes should keep that step, along with installing the Go language server binary, which every developer's machine needs for code intelligence.